A professor launching a small new clinic has only a handful of example files and guides to upload. She wants her students to realize that the in-house materials will not take them far.

The `research-start` skill in the legal-clinic plugin of Anthropic's anthropics/claude-for-legal repository covers this case. The files a supervising attorney uploads at setup are called seed documents and are listed under `## Seed documents` in the plugin's CLAUDE.md. When the `LIMITED DATA` flag is set there, the skill tells Claude to add a one-line note to the research roadmap:

"Clinic has fewer than 10 seed docs; your professor's precedent bank is thin — lean harder on primary sources and flag what's missing for your supervisor."

The note is tied to that flag being set, and it gives the student two tasks: rely more on primary sources and report the missing material.